Pulpit AI, a tool that turns pastors' sermons into content, reduced its operational costs by 80% while maintaining high-quality output, according to Anthropic's case study on the company. The saving came when it switched to Claude Sonnet. Founder and CEO Michael Whittle described the speed of the change this way: "When we integrated Claude Sonnet into our platform, our costs went down 80% overnight."